The Pooled budget priority card in Organization settings > Usage controls which pooled group budget (a group's shared monthly amount, in beta on Claude Enterprise plans) pays when a user belongs to several groups that have one. By default the largest pooled budget pays first, followed by the next largest with usage remaining. To override this, select "Custom order," arrange the groups with the arrows, putting the most specific team first, and click "Save order." The first pooled budget in the list with budget remaining then pays.